**Configuring a gateway allowlist for memory store routes**

When traffic to the Claude API passes through an internal gateway, the routes for Claude Managed Agents memory stores have to be allowed by method and path. Memory stores are workspace-scoped collections of text documents that persist across agent sessions, and they are in public beta. Their raw HTTP routes sit under `/v1/memory_stores`. These six are a subset of the full API:

```
POST   /v1/memory_stores
POST   /v1/memory_stores/{memory_store_id}/archive
GET    /v1/memory_stores/{memory_store_id}/memories
POST   /v1/memory_stores/{memory_store_id}/memories/{memory_id}
GET    /v1/memory_stores/{memory_store_id}/memory_versions
POST   /v1/memory_stores/{memory_store_id}/memory_versions/{version_id}/redact
```

A read-only role can take the two `GET` routes, which list memories and list memory versions (the immutable `memver_...` snapshots of each change). A writer role adds `POST` on the base path, which creates a store, and `POST` on `/memories/{memory_id}`, which targets a single memory.

A blanket rule that allows every `POST` under the base path also lets through two actions that deserve separate rules, because both are `POST` requests to an action suffix:

- `/archive` has no reverse operation. An archived store cannot be attached to new sessions and rejects new memory writes.
- `/redact` scrubs one historical version, chosen by its version ID, and is the tool for leaked secrets, PII and user-deletion requests. It clears the version's `content`, `content_sha256`, `content_size_bytes` and `path`, and leaves the record of actor and timestamps in place.

The gateway must also handle beta headers carefully. Memory store requests use `agent-memory-2026-07-22`. A gateway that adds `managed-agents-2026-04-01` to them as well causes a 400, since the two cannot be sent together on a memory store request. Attaching a store to a session is a session call and still uses `managed-agents-2026-04-01`.

Operators working from a terminal reach memory stores with `ant beta:memory-stores ...`.